A hospital supplier's IT team writes a script that bundles one claude.ai chat with all its attachments and documents. The developer's single download helper takes every entry's `id`, which is right for files but wrong for the documents Claude drafted.

In the Compliance API (Claude Enterprise organizations, Compliance Access Key with `read:compliance_user_data`), Get chat messages lists three arrays on a message. To download an entry, send its identifier to the content endpoint for the array it came from:

- `files`, the user's attachments: pass `id`.
- `generated_files`, files the assistant created through tool use: pass `id`.
- `artifacts`, versioned documents from the assistant: pass `version_id`.

Artifacts differ because all revisions share one `id`, such as `claude_artifact_01HqRsTuVwXyZa2BcDeFgH4J`, while each revision has its own `version_id`, such as `claude_artifact_version_01KmNpQrSt3UvWxYz5AbCdEfG`. The helper should take both the array name and the entry, then choose the endpoint and the identifier from the name.